Logs from a comic-book translation tool show three summary requests launched on three consecutive turns. The chat had crossed its size limit, the first summary hadn't returned, and the size test kept passing.

Background compaction on the Claude API (beta `compact-2026-09-04`, select models) extends the compaction loop's size check with one condition: no compaction request may be pending. Anthropic's Python example, which works through a list `QUESTIONS`, uses this test:

```python
conversation_tokens = response.usage.input_tokens + response.usage.output_tokens
if (
    conversation_tokens > COMPACT_AT_TOKENS
    and turn < len(QUESTIONS)
    and pending is None
):
    sent = len(history)  # then start the compaction request
```

Output tokens are included because the reply is sent again with the next request. `turn < len(QUESTIONS)` skips the last turn, and `pending` holds any in-flight request. The example's threshold of 2000 is deliberately low; `COMPACT_AT_TOKENS` should sit near the app's real input budget.